# Worked Example: A Revenue Projection Under the xlsx Skill's Rules

Suppose a user wants revenue projected at 5% growth from figures in a workbook. This example applies the instructions that the `xlsx` skill, in the Excel demo of Anthropic's `claude-agent-sdk-demos` repository, gives Claude for financial models.

The work begins with the data. The skill recommends pandas for analysis, visualization and basic operations:

```python
import pandas as pd

df = pd.read_excel('file.xlsx')  # Default: first sheet
all_sheets = pd.read_excel('file.xlsx', sheet_name=None)  # All sheets as dict

df.head()      # Preview data
df.info()      # Column info
df.describe()  # Statistics
```

A table can be written back out with `df.to_excel('output.xlsx', index=False)`.

The growth rate comes next. It is an assumption, like a margin or a multiple, and all assumptions belong in separate cells. With revenue in `B5` and the rate in `B6`, the projection is `=B5*(1+$B$6)`. The skill rejects `=B5*1.05`, since formulas should use cell references instead of hardcoded values.

Formatting follows fixed rules. The year labels are text strings, so they read "2024" and never "2,024". Revenue takes the `$#,##0` format, and its header must give the units, for example "Revenue ($mm)". A negative figure shows as (123), in parentheses, without a minus sign.

Five checks guard against formula errors. Each reference, including `$B$6`, is verified as correct, and ranges are examined for off-by-one errors. The formula must be consistent across all projection periods. Edge cases are tested, such as a zero value or a negative number. A final check verifies that the model has no unintended circular references.